Voice-Activated Smart Home and Personal Voice Journal are the last two project ideas in the ElevenLabs <> Claude cookbook (anthropics/claude-cookbooks). The Voice-Activated Smart Home is a natural conversation interface for controlling home devices, meant to take complex questions like "Is it cold enough to turn on the heater?" instead of simple on/off commands. The Personal Voice Journal is a daily journal kept by speaking; the cookbook suggests Claude can organize entries by theme, track mood over time and surface relevant past entries when they are needed.